**Q: Claude Code sandbox: keep the network restrictions, drop the file restrictions. Possible?**

Yes, with `sandbox.filesystem.disabled`. Claude Code's sandbox isolates Bash commands from both your filesystem and your network, and this key turns off the filesystem half while the network isolation stays in place.

Watch where you put it. Its scope is user or managed, which means `~/.claude/settings.json` or the managed settings your organization deploys. It cannot go in the project file (`.claude/settings.json`) or the local file (`.claude/settings.local.json`), even though neighboring keys such as `sandbox.filesystem.allowWrite` can go in any of the four.